Three new hires start Monday at a catering company, and Rosa, who handles staffing, wants them added to the company's Claude Team plan before they arrive. The admin area looks different from the last time she added someone, and she is about to message the owner to ask where the option went.

It is in plain view. In the new Organization settings layout on Claude Team and Enterprise plans, inviting members starts from the plus button at the top of the page, the same area that holds Search. Rosa opens Organization settings and selects the plus button to invite the three new members, without opening any section in the menu. These directions fit the new layout, which she can confirm by seeing the search box at the top of the page and not inside the menu.